**If an Agent Skill triggers when it should, what else is left to evaluate about its results?**

Two dimensions cover what happens after activation. Instruction following checks whether Claude accurately does what the Agent Skill tells it to do. Example failures are skipped validation steps and use of the wrong libraries.

Output quality looks at the product: does the Skill deliver results that are correct and useful? A generated report with formatting errors or missing data fails here.

Keep them as separate approval gates, since one examines Claude's adherence to the instructions and the other examines the finished work. If output quality stays low, rewrite the instructions or add validation steps.